Connectors need reconnecting, local MCP servers need setting up, and the wanted plugins, skills and scheduled tasks need turning on once data arrives on a new device from a zip file. Projects need attention as well: their instructions are accepted on each project's page, where copied folders are re-added using **Add** beside **Folder**. These tasks make up the last step of importing an export into Claude Desktop on third-party (3P), and the user performs them.